**Questions and Answers for a Recruiting Team Considering the Metaview Plugin for Claude**

*What does the Metaview plugin say it lets a user do in Claude?*
According to its Claude marketplace listing, the plugin carries Metaview's hiring intelligence into Claude. The listing says users can query conversations, source candidates and start outreach, and that they can search, analyze and draw insights from their recruiting data.

*How does Claude relate to Metaview's own AI agents?*
The listing describes using the two together. It says Claude can work alongside Metaview's AI agents so that every conversation and signal is turned into hiring decisions that are faster and better. This is how the listing itself describes the benefit.

*Which tools have fields or reports in their names?*
Three tools refer to fields: `list_fields`, `list_field_values` and `create_ai_field`. Two refer to reports: `create_report` and `search_reports`. Each of these groups contains one tool whose name starts with "create".

*Which tools refer to sequences?*
Five of them do. `list_sequences` and `manage_sequence` name sequences alone, while `list_sequence_candidates`, `manage_candidate_sequence` and `find_candidate_in_sequences` name candidates as well.

*Does any tool name mention permissions?*
One does. The Metaview plugin includes `list_send_on_behalf_permissions`, which follows the five sequence tools at the end of the listing's tool list.

*Where is the plugin listed?*
It appears in the Claude marketplace at claude.com/marketplace/plugins/metaview, with an "Add to Claude" link.